A developer whose agent writes product descriptions for a furniture shop is about to go looking for a testing tool. According to Anthropic's launch-your-agent skill, Claude Managed Agents needs no separate eval product.

The Outcome rubric, the list of checks defining a good result, is the per-run eval. A grader scores every session against it and records the verdict, such as `satisfied` or `needs_revision`, plus an explanation in the session's `outcome_evaluations[]`. Session `usage` gives cost per case alongside quality.

To test against a golden set, meaning real past cases with known-good results, she runs N sessions on the same agent version, one per test case. The skill calls this cheap to script: loop over the cases, create a session, kick off with the case as input, and collect verdicts and outputs. She pins the agent `version` so that the results are comparable.